`event.stop_reason.type` says why a Claude Managed Agents (beta) session emitted `session.status_idle`. A loop that follows dynamic workflow runs leaves only when that value is `"end_turn"` and its set of open run IDs is empty at the same moment. At any other idle it keeps waiting. Idles with `budget_reached` or `retries_exhausted` fall through the test, and the developer adds code for them in this same branch. Python:

```python
case "session.status_idle":
    if not open_runs and event.stop_reason.type == "end_turn":
        break
    # Any other idle: still waiting. Handle budget_reached and retries_exhausted here.
```

`open_runs` holds the IDs of runs that were created and have not ended.